A newsroom research tool disconnects a departing client from Claude. The first attempt returns `503`, the second succeeds, and the reported list of ended links is shorter than the team expected.

That is normal for the revocation endpoint of Claude Platform OAuth, which is in beta. A `503` from `https://auth.claude.com/v1/oauth/revoke` means the request didn't finish, and whatever it ended stays ended. The correct response is to retry with backoff, keeping the same parameters but supplying a new client assertion, the short-lived JWT from your identity provider that authenticates the app.

The retry completes the remaining work. Its `revoked_connection_ids` list omits connections that the earlier request already ended, which explains the short list. The tool shouldn't read that list as the total across both attempts, or treat an absent ID as proof that a connection is still active.